dd-meeting-prep, a skill in the private-equity plugin of Anthropic's anthropics/financial-services repository, suggests five questions for an expert network call. They ask how the expert views the company's positioning in the market, which secular trends are driving the space, who the strongest competitors are and why, and what risks an investor should be aware of. The fifth reads: "If you were buying this business, what would you diligence most carefully?"